Two engineers might argue at length over whether a Claude API eval's grader is too strict, only to discover that the eval's code fails to execute at present. That situation is more common than expected. Finding a recent results file, or taking a handful of cases through the eval from start to finish, settles the matter before detailed auditing begins. This initial end-to-end run is the opening move of an eval health audit.